# A Conversation About Upgrading a Website Builder's Claude Prompts

Two engineers were planning the move of their chat-based website builder from an earlier Claude generation to a current Claude model with preserved thinking.

"Our templates are one-liners, like 'Create an analytics dashboard,'" said Ines. "Do they need to change?"

Tomas said they did. A prompt migrated to current Claude models should spell out precisely what the output should look like. He also suggested modifiers, phrases that request more quality and detail and can lift the result. He typed out the extension to her example:

```text
Include as many relevant features and interactions as possible. Go beyond the basics to create a fully-featured implementation.
```

"Customers often want hover effects and animated menus," Ines said.

"Then the prompt asks for them by name. Animations and interactive elements need an explicit request whenever we want them."

Ines proposed a shortcut: when a customer switches animations on halfway through a session, the app could rebuild the system prompt with the new instruction. Tomas objected. On Claude models with preserved thinking, rebuilding the system prompt or the tools invalidates every later thinking block, the portions of assistant turns that hold Claude's thinking. The Claude API request can then get a 400 error. Editing an earlier message or summarizing old turns in place causes the same invalidation.

"So how does the instruction reach the model?"

"We use a mid-conversation system message and leave the original prompt alone," he said. "For long sessions, we use server-side context management and retire the code that overwrites old turns with summaries."